**Q: My impression is that the system-design skill in Anthropic's Engineering plugin stops at APIs and data models and leaves out operational concerns like traffic growth and outages. True?**

That impression is mistaken. The fourth step of the skill's five-step framework, Scale and Reliability, is devoted to those concerns. It lists load estimation, horizontal versus vertical scaling, failover and redundancy, and monitoring and alerting.

Traffic growth is addressed by estimating load and by comparing horizontal scaling (adding more machines) with vertical scaling (using larger ones). Failover and redundancy address outages, and monitoring and alerting complete the step. In the skill, which is published in the anthropics/knowledge-work-plugins repository, Scale and Reliability comes after Deep Dive and before Trade-off Analysis.